An empty list of workspaces from the Claude API can mean that the service account has been archived. Memberships show up only for active service accounts, so querying an archived one with no `page` cursor (the pagination query parameter) yields no entries rather than an error. Supplying a cursor for an archived account gives a 400 invalid-request error instead. This is how `GET /v1/organizations/service_accounts/{service_account_id}/workspaces`, the List Workspaces For Service Account endpoint, treats archived accounts.